"Whose login will it use?" asked Tomás, the controller at a small software firm, when the team proposed letting Claude look up billing details in their channels. He assumed that someone in finance would have to lend a Stripe account, and he suspected that it would be his.

Nobody has to lend one. With the Stripe connector in Claude Tag, Claude connects to Stripe with its own credential, not a person's. The admin creates a key in Stripe for this purpose. It should be a restricted key with read-only resource permissions, not the account's full secret key.

That key goes into the **Claude's secret key** field of the connect form, which opens from **Organization settings > Claude Tag > Claude's connectors** after clicking **Add** and selecting **Stripe**. Claude then uses this credential to answer billing and subscription questions in channels where the connector is on.